Rapid movement from testing to production came from a straightforward API integration and predictable outputs, and reliable code generation made extensive error-handling infrastructure unnecessary. Anthropic's customer case study reports that experience for Vibecode, describing how the company integrated Claude into its platform for building mobile apps from a phone without writing code.